Sometimes Java classes need to share fields while the JSON from Claude structured outputs stays on a single level, as in `{"a": "hello", "b": "world"}`. In the Claude Java SDK, which generates the schema from your classes, put the shared field in a parent class and extend it. Inheritance gives that flat result, whereas composition (holding another class as a field) gives nested JSON.

```java
static class Base { public String a; }

static class Derived extends Base { public String b; }
```